A spending tracker has run for months at a translation bureau on Claude Enterprise, and a teammate now wants to copy it as the starting point for a new budgeting tool. The tracker reads `user_cost_report` under `/v1/organizations/analytics/`. A second job reads active-user summaries from the same prefix.

Copying is the wrong start. Four cost and usage report endpoints of the Claude Enterprise Analytics API are legacy: `usage_report`, `cost_report`, `user_usage_report`, and `user_cost_report`. They remain supported, so the existing tracker can keep running. New integrations, including the budgeting tool, should use the Usage and Cost Analytics API instead, and the bureau's Analytics API key with the `read:analytics` scope works with it.

The second job needs no change. The legacy label covers only those four endpoints, and the other Claude Enterprise Analytics API endpoints are not legacy.